A catering company still has last year's menu, an old price sheet and a promotional video on its website. The owner, Giulia, does not want Claude drawing on any of them when it searches the web for customers. She has been unlinking the pages from her navigation bar and hoping nobody finds them, although the files remain online.

The stronger step is to take the material down. Removing content from your own site is the best way to ensure that it won't appear in Claude outputs when Claude searches the web. The method applies to all content types, so it covers Giulia's menu page, the price sheet and the video alike. Since she no longer needs any of the three online, she can delete them from the site and stop relying on hidden links.